Fourteen MCP client requests could not be answered with a request for more input at the time Model Context Protocol proposal SEP-2322 (Multi Round-Trip Requests, created 2026-02-03) was written. Four list prompts, resources or tools: `ListPromptsRequest`, `ListResourcesRequest`, `ListResourceTemplatesRequest` and `ListToolsRequest`. Four concern tasks: `GetTaskRequest`, `ListTasksRequest`, `CancelTaskRequest` and `TaskInputResponseRequest`. The remaining six are `PingRequest`, `InitializeRequest`, `CompleteRequest`, `SetLevelRequest`, `SubscribeRequest` and `UnsubscribeRequest`. On all of these, a server is forbidden from returning an `InputRequiredResult`.